A developer at an engineering consultancy runs an hourly job that copies Claude session records into an internal archive. Each run downloads the whole list and compares it with the previous copy to find what changed, and the job gets slower as the list grows.

The remote session list in the Compliance API can do that filtering itself. As of December 3, 2026, it can return just the sessions that have had activity since a chosen time. Two query parameters work together:

- `order_by=updated_at`
- either `updated_at.gte` or `updated_at.gt`, set to the time of interest

The job can remember the point that it last reached and pass that time on the next poll. Sessions with no activity since then stay out of the response, so the home-made comparison against the full list is no longer needed.